**Worked example: which Claude Enterprise cap applies at Pluto?**

Pluto, an example organization on Claude Enterprise, used all three levels of spend caps. It took its organization ceiling, the total it can draw in a month, from the budget owner's number. It then set group caps, the per-member limits that each group's members inherit, sized to each unit's typical member. The narrowest level, the per-member override, came later.

**Case 1: heavy Claude Code users in Platform.** The first month's usage review showed a handful of Platform engineers whose Claude Code work ran well above the group's typical usage. Pluto gave those engineers overrides and left the Platform cap alone. A higher group cap would have lifted the limit for every engineer, including those already well within it, whereas overrides target only the outliers. An override may sit above or below the group's number, but it never lets anyone draw past the organization ceiling. If Pluto's list of overrides kept growing, the signal would be to give those engineers their own group.

**Case 2: a member in two capped groups.** Suppose an engineer with no override belongs to both Platform and Payments & Trust, and each group carries a cap. The answer depends on the Multi-group spend limit setting, found under Spending defaults. It is organization-wide, and Pluto chooses whether the higher or the lower group cap wins. An administrator shouldn't assume the more generous cap applies. That assumption fits the permissions union rule, where the broader grant always wins, but for spend the organization makes the choice itself.